A key that was removed can go on working in Keycloak even after an administrator has loaded a self-hosted Claude Managed Agents deployment's new key set. The realm, which accepts the deployment's workload authorization grants, keeps the set in both the identity provider and the deployment's client, and both copies need replacing immediately. The step that follows, and that guards against the old key, is clicking **Save** on the **Settings** tab of the deployment's client.